**Q: Two clients, same surname. How does alts-brief avoid briefing the wrong one?**

The alts-brief skill in Claude for Financial Advisors tells Claude never to proceed on a name match alone. It reads no CRM, so the matching happens in the reads: the data pulls that Claude dispatches to each platform, using the name and entity level the advisor gave. When a read finds several candidates, or finds a different household, it returns `IDENTITY MISMATCH` along with what it saw. At that point Claude is to show the advisor the candidates and ask which one is meant before building anything on that name.